**The prompt asked for `get_weather`, but no call came back**

A response with only text is a possible outcome even after the user turn said `What's the weather like in London? Use the get_weather tool in your response.` Naming a tool in the prompt is the way to aim for one tool on models like Claude Fable 5.2 that return a 400 error for forced calls, yet the decision remains with Claude because the Messages API parameter `tool_choice` is `auto`. Before running the weather function, the application should confirm that the response's `content` includes a `tool_use` block.